Jamal, a new sales rep, hears from a teammate: "I sent you my proposal plugin in Claude." He checks his email for a file and finds nothing, and Claude doesn't seem to follow the proposal format either.

On Team and Enterprise plans, a plugin that another member of the organization shares doesn't come as an attachment. It appears in his list of plugins at claude.ai/customize/plugins/yours. Some shares arrive already turned on, while others stay off until the recipient enables them, which may explain why nothing changed for Jamal. He opens the plugin and turns it on if it's off.

The plugin stays in his list for as long as his teammate keeps sharing it.